Parallel work in Claude Code comes in two forms. When a single task divides into parts, those parts can be handled at the same time by several agents, while one of them hands out subtasks, keeps things coordinated and combines what comes back; this is spawning multiple Claude Code agents under a lead agent. When the goal is instead to have several complete sessions going side by side and monitor them on one screen, the feature to use is background agents.